A team that wants Claude present in its shared conversations, keeping pace with everyone as the discussion happens, can add Claude to a channel in a workspace like Slack. Claude then follows the channel in real time alongside all of its members. The product that provides this is Claude Tag, offered to organizations on Team and Enterprise accounts.